`frontier_services_data_use_enabled` is the `type`, and the default `type` value, of the `FrontierServicesDataUseEnabled` update in the Claude Compliance API. It states that the frontier services data use setting was changed for an organization. The update is an element of the `updates` array on a `ClaudeOrganizationSettingsUpdated` activity returned by `GET /v1/compliance/activities`. Its `current_value` and `previous_value` are optional booleans or null.

```json
{
  "type": "frontier_services_data_use_enabled",
  "current_value": false,
  "previous_value": true
}
```